`zoom.joinMeeting`, a method in `@zoom/meetingsdk-react-native`, accepts a single object in the React Native join-meeting example of the Zoom plugin, a partner-built Claude plugin in anthropics/knowledge-work-plugins. Four fields appear in that object: `userName`, `meetingNumber`, `password` and `userType`. The meeting number is written as a string, and `userType` is set to `1`.

```tsx
const zoom = useZoom();

await zoom.joinMeeting({
  userName: 'participant-name',
  meetingNumber: '123456789',
  password: 'meeting-password',
  userType: 1,
});
```

The name, number and password shown here are placeholders that stand in for real values.